Before lunch, Hannah started a long refactor in the background with `claude --bg`. Later she wanted to pick that session up again the same way she picks up her ordinary ones. She also worried that it would switch to the model she had chosen in a different session that afternoon.

Claude Code 2.1.144 handled both concerns. It added `/resume` support for background sessions: sessions started via `claude --bg` or from agent view appear in the list alongside interactive ones, and each is marked with `bg` so the two kinds can be told apart. In the same release, resumed sessions began keeping the model they had been using, instead of picking up another session's `/model` choice. Hannah types `/resume`, picks the entry marked `bg`, and continues on its original model.